A technical writer wonders why salespeople keep giving customers answers that were right last week but are wrong today, even though the documentation is kept current.

Anthropic's June 5, 2026 article on Jared Sires describes how hard this is inside Anthropic itself. According to the article, Anthropic ships product changes every 24 to 48 hours, and customer questions tend to land on the newest details: batch API SLAs, prompt caching discounts, model pricing and SDK behavior. For Sires, then an account executive, answering well meant searching Slack, Google Docs, internal knowledge bases and the developer documentation, then repeating the search day after day with a slightly different set of facts. "Having to relay technical documentation to customers is pretty hard, especially here at Anthropic when your products evolve so quickly," he said.